According to its weekly report, a locksmith-training Q&A bot has declined zero questions since the switch, and the column for spoken replies is blank as well. The developer is evaluating `claude-sonnet-4-6` with the OpenAI Python SDK and nearly concludes that the model answers everything.

The report is reading fields that hold nothing on this path. Through the Claude API's OpenAI SDK compatibility layer, which lets an official OpenAI SDK call `https://api.anthropic.com/v1/`, `choices[].message.refusal` and `choices[].message.audio` are always empty. A zero derived from `refusal` therefore says nothing about how `claude-sonnet-4-6` responded, and no sound data arrives in `audio`; the `audio` and `modalities` request fields are ignored too.

Both columns should be removed from the report. The fully supported `choices[].message.content` and `choices[].finish_reason` are the fields to review instead. This layer is primarily for testing and comparing models and is not considered production-ready for most use cases.